**Decision guide: does the Oracle AI Data Platform Workbench Spark Connectors plugin name your data source?**

This guide helps a Claude Code user check a data source against the listing for Oracle AI Data Platform Workbench Spark Connectors, a plugin of Spark connector skills for Oracle AI Data Platform Workbench. Work through the questions in order.

**1. Is the data in an Oracle Autonomous Database?** The listing covers ALH, ADW and ATP. If your database is one of these, the next choice is the authentication method, and the listing offers wallet, IAM-DB-Token or API-key.

**2. Is it in ExaCS or in a Fusion, EPM or Essbase system?** The plugin's description names ExaCS, two Fusion entries (Fusion ERP REST and Fusion BICC), EPM Cloud Planning and Essbase 21c.

**3. Is it a stream, an object store or Iceberg data?** OCI Streaming (Kafka), OCI Object Storage and Apache Iceberg all appear in the description.

**4. Is it one of the systems that the listing groups as "external systems"?** That group contains:
- PostgreSQL
- MySQL/HeatWave
- SQL Server
- Snowflake
- Azure ADLS Gen2
- AWS S3
- Excel

**5. Is it absent from every list above?** Two entries in the external group are not tied to a single product: generic REST and custom JDBC. If your system is reached through a REST interface or through JDBC, those are the entries to examine.

Storage shows up in two places. OCI Object Storage is listed before the external group, while AWS S3 and Azure ADLS Gen2 are listed inside it.